A developer working for a podcast network wants written text of editorial meetings to appear while people are still talking. The meetings happen on Zoom, and she plans to run a bot on a Linux server. Her question is what order the pieces go in.

The Zoom plugin's `meeting-sdk/linux` skill describes a transcription bot architecture for the Zoom Meeting SDK for Linux with five stages. The bot joins the meeting, calls `StartRawRecording`, subscribes to audio, streams that audio to AssemblyAI or Whisper, and generates a real-time transcript.

The order follows from a rule of the Meeting SDK: it requires explicit permission for raw data, so `StartRawRecording` has to come before the audio subscription. This architecture subscribes only to audio. The skill points to scenario 1 in `concepts/high-level-scenarios.md` for more on this design.